**Q: New here. A coworker told me Channels and skills that come from MCP servers are "Admin-enabled" on our Enterprise plan. What does that mean, and can I switch them on myself?**

"Admin-enabled" means a Claude Code feature stays off until an organization admin turns it on. Channels and Skills from MCP servers both carry that status on the Team and Enterprise plans. Unless you are an admin of your organization, you need to ask one to enable them.

Individual subscribers have no such step: on Pro, Max, and Ultra, both Channels and Skills from MCP servers are available. These plan rules describe sessions where you sign in to Claude Code with a claude.ai account, not sessions that authenticate through a cloud provider or an Anthropic Console API key.